Claude's context window has a limit, and it fills up as a conversation continues, since every new turn contributes additional tokens. Two common patterns push requests toward that limit. In the first, an application keeps sending Claude more files. In the second, an agent built on Claude holds conversations that run longer and longer. Either way the token count climbs toward the most the window can hold.